After a weekly planning session, a manager types her own request to rewrite the summary as an announcement, and the Claude-based tool complies. Getting open-ended output by prompting edits makes the product promptable on Claude Platform, and so would opening a chat or tailoring the instructions in her own words. Had only the developer written the instructions, with users unable to extend or alter them, this meeting recap would be non-promptable because of limited instructions.